**Handling the three outcomes of a Claude API request that uses server tools (Python)**

Server tools are tools whose code Anthropic runs, such as `web_search` and `code_execution`. When you enable one, Claude can search, read what came back, decide that another search is needed and keep going inside Anthropic's infrastructure. One request from your application may cover several such runs, and your code takes no part in them. Your handler still needs to branch on three values of `stop_reason`.

1. **`"end_turn"`.** Read the final answer.
2. **`"pause_turn"`.** The server-side loop caps its iterations, and Claude reached the cap while still working. The task is unfinished. Send the conversation again with the paused response included, and Claude resumes from that point.
3. **`"tool_use"`.** Claude called a client tool, meaning one that your application runs. If the same group of parallel calls also includes a server tool, that server tool has not run yet, and its `server_tool_use` block arrives without a result block. Return `tool_result` blocks for the client tools only. The API runs the server tool once it has them.

In this sketch, `send`, `add_assistant_response`, `run_client_tools` and `add_tool_results` are helpers that you write yourself:

```python
response = send(conversation)
while response["stop_reason"] in ("pause_turn", "tool_use"):
    add_assistant_response(conversation, response)
    if response["stop_reason"] == "tool_use":
        results = run_client_tools(response)     # client tool_use blocks only
        add_tool_results(conversation, results)  # a user message of tool_result blocks
    response = send(conversation)
```

Other values, such as `"max_tokens"`, `"stop_sequence"` or `"refusal"`, also end this loop, and your application should handle them after it exits.